**Isn't `disable_parallel_tool_use` a top-level request field?**

I want to stop Claude from returning several tool calls in one response, so I put the flag next to `model` and `max_tokens` in my Claude API request. Is that right?

**Answer:** No, it isn't a top-level parameter. Parallel tool use is on by default, and you switch it off by setting `disable_parallel_tool_use: true` inside the `tool_choice` object:

```json
{
  "tool_choice": {"type": "auto", "disable_parallel_tool_use": true}
}
```

What the flag does depends on the `type` beside it. With `auto`, Claude calls at most one tool in each response. With `any` or `tool`, Claude calls exactly one, but models that lack forced tool use return a 400 error for those two types.